**Deciding whether old tool results should be cleared**

Two checks come before trimming a Claude API agent's history: the loop must be long, and the content to be cleared must no longer be needed. If either fails, trimming is skipped. If both hold and bulky results keep piling up, the server-side choices are context editing or compaction. A client-side prune at natural boundaries is the alternative, subject to whether the model runs the preserved-thinking check. Whichever is chosen, the prompt cache breaks starting at the location of every edit.